The purchase agreement, not the tool, determines which items block a closing; the tool only reads it. Obtaining consents, filing forms and drafting documents also fall outside the tool's job, which is to track that they must be done, and it signals when closing is possible without closing the deal itself. These are the stated boundaries of closing-checklist, a skill in the corporate-legal plugin of Anthropic's claude-for-legal repository.